A Claude Enterprise organization may want its Business Associate Agreement (BAA) with Anthropic to reach the sessions that members run on their own computers. Three kinds of session qualify: Cowork in Claude Desktop, Claude Code in the Code tab of Claude Desktop, and Claude Code in the terminal. Together these are called local mode, written as Claude Code (local mode) and Cowork (local mode). The organization setting that places both under the BAA is named the HIPAA configuration.